**Q: Claude Academy connector: what endpoint, and what tools does it expose?**

It is a Model Context Protocol (MCP) server at this address:

```
https://academy.claude.com/mcp
```

The server offers four tools, all read-only:

- `search_academy` runs a keyword search across courses, lessons, tutorials, and use cases.
- `get_content` reads one item by its Academy path or URL.
- `list_content` lists everything published on Academy, with optional filters.
- `show_content` shows one item, as an interactive card in apps that support it.

Claude Academy is Anthropic's free learning site for Claude, and these four tools only read its public learning content.